The `content` of a message in a succeeded Claude Message Batch result is made of blocks, each with a `type`, so code using the Anthropic Python SDK selects by type instead of assuming a position. The goal is the first text block, or an empty string if the message contains none. One expression covers both cases: `next((b.text for b in msg.content if b.type == "text"), "")`.

```python
def first_text(result):
    # result: a succeeded item from client.messages.batches.results(batch.id)
    msg = result.result.message
    return next((b.text for b in msg.content if b.type == "text"), "")
```